Fresh tokens keep getting rejected for a weather app's forecast-summary agents. The identity team recently cut proxy token lifetimes to 60 seconds, and since then the server refuses each one as soon as it arrives.

The cause is a renewal margin. A self-hosted Claude Managed Agents server with `inference.credentials.supplier: oauth_exchange` caches its model gateway tokens. It stops using a cached token a set time before expiry and gets another for the next model call. That time is `inference.credentials.renew_before` (`CMA_INFERENCE__CREDENTIALS__RENEW_BEFORE`), and its default is `90s`. The server also refuses any token that is valid for less than this value, which a 60-second token always is under the default.

Keep the value below the tokens' lifetime:

```yaml
inference:
  credentials:
    supplier: oauth_exchange
    renew_before: 20s
```

A 60-second token is now accepted and used until 20 seconds before it expires.